**Q: If someone mistypes the environment name in my Claude Code deploy command, I figure the command should list the allowed names and stop rather than carry on. Is that what Anthropic's plugin-dev guidance shows?**

It is. The argument validation pattern in the advanced-workflows reference of plugin-dev's command-development skill compares `$1`, the slash command's first argument, against a list of allowed values:

```markdown
valid_envs="dev staging production"
if ! echo "$valid_envs" | grep -w "$1" > /dev/null; then
  ERROR: Invalid environment '$1'
  Valid options: dev, staging, production
  Exit.
fi
```

On a mismatch, three things happen: the command reports the invalid value, lists the valid options (dev, staging and production in this example) and exits. A value found in the list passes the check, and the template continues with "Environment validated. Proceeding...".